During a demo of a field-inspection app, one participant's picture shows up sideways in Marco's captured frames while the others look normal. He suspects his decoding code.

The explanation may be simpler: raw video streams from the Zoom Windows Meeting SDK can arrive rotated. Every frame, a `YUVRawDataI420` object, reports its orientation through `GetRotation()`, which returns 0, 90, 180 or 270 degrees. A value of 0 means normal orientation. Any other value means the frame needs rotating before it is displayed or processed. The raw video capture guide in the Zoom plugin for Claude checks this in its frame handler:

```cpp
void ProcessFrame(YUVRawDataI420* data) {
    int rotation = data->GetRotation();  // 0, 90, 180, or 270

    if (rotation == 0) {
        SaveFrame(data);
    } else {
        RotateFrame(data, rotation);
        SaveFrame(data);
    }
}
```

By adding this check, Marco leaves upright frames untouched and turns the others before saving them.